**`hosts`, `hosts_truncated` and `ports_truncated`**

`hosts` is an optional string array on the Compliance API activity `ccr_agent_proxy_rule_created` (`GET /v1/compliance/activities`). It lists the host name patterns that a new Claude Code agent proxy rule matches, such as `"api.example.com"` or `"*.example.com"`. Patterns are in canonical form: lowercase, with internationalized names in their ASCII encoding. At most 100 entries are included, and the boolean `hosts_truncated` is true when the configured set is larger. `ports_truncated` plays the same role for the `ports` list, flagging that some configured ports were omitted.